# How to keep an MCP webhook subscription alive

Under SEP-3415, the MCP Events Extension proposal (created 2026-10-05, status Final), a client keeps a webhook subscription running by repeating `events/subscribe` with the same name, arguments and callback URL under the same authenticated principal.

1. **Suggest a lifetime.** Put it in `ttlMs`, in milliseconds. The server decides, and the `refreshBefore` timestamp in its response is the authoritative grant.
2. **Schedule from the grant.** The server may clamp the suggestion in either direction. A clamped grant is not an error, and TTL values have no rejection path, so time the next call from `refreshBefore` and not from the `ttlMs` that was sent.
3. **Send the last persisted cursor.** The cursor is an opaque, server-defined position in the event sequence.

```jsonc
{
  "jsonrpc": "2.0",
  "method": "events/subscribe",
  "id": 3,
  "params": {
    "name": "incident.created",
    "arguments": { "severity": "P1" },
    "delivery": {
      "mode": "webhook",
      "url": "https://proxy.example.com/hooks/client123",
      "secret": "whsec_<base64-of-24-to-64-random-bytes>"
    },
    "cursor": "cursor_xyz",
    "ttlMs": 3600000
  }
}
```

If the subscription is live and `cursor_xyz` is at or behind the in-flight position, the cursor has no effect. If the subscription lapsed or the server restarted, delivery starts or restarts from it. The server keeps the value only long enough to initiate delivery.

4. **Change the cadence when needed.** Every refresh grants the TTL again under the rules of the first subscribe. A different `ttlMs` lengthens or shortens the cycle, and a finite `ttlMs` turns a no-expiry subscription back into a finite one.
5. **Check `deliveryStatus`.** A successful refresh is the client's liveness signal and sets `active` to `true`. If repeated failures had suspended delivery (`active: false`), the server resumes retrying the pending events.